"Not yet supported" is how the Claude Managed Agents (beta) API rejects `vault_ids` in a session update. Vault IDs are a session's references to MCP credentials, and the field is create-only. The SDK does expose `vault_ids` as an update parameter, which makes the call look valid until the API refuses it. Vaults have to be attached at the moment the session is created.